A data platform lead at a logistics firm has been told that the team's Databricks work is moving to Oracle's data platform. Oracle has a migration toolkit for the job, and she wonders whether she can simply describe what she wants moved in ordinary sentences.

The Oracle AI Data Platform Workbench Databricks Migrator is a plugin for this purpose. Oracle made it, and it is listed in the Claude plugin marketplace on claude.com. The plugin lets users drive the Oracle AI Data Platform (AIDP) Databricks Migration Toolkit in natural language, so the lead states her request in words and the toolkit is operated through the plugin. Its listing is at https://claude.com/marketplace/plugins/oracle-ai-data-platform-workbench-databricks-migrator.